**From the goal to the term in Code Modernization**

Rebuilding a system on a new architecture is what the Code Modernization plugin calls reimagine. Rewriting it in a different technology goes by transform, and keeping the technology while adopting a newer version is uplift. A newer version breaks certain things, and what counts is which of them this particular code really uses. The list of those breakages is known as the delta catalog.